**Raw Data Pipe and visual artifacts in the Zoom Video SDK for Windows**

The Raw Data Pipe is one of two approaches to rendering video in the Zoom Video SDK for Windows, the other being the Canvas API. In its table of common video issues, the `video-sdk/windows` skill of the partner-built Zoom plugin (anthropics/knowledge-work-plugins) names the Raw Data Pipe as the cause of artifacts or tearing. The solution it gives is to switch to the Canvas API, which displays video by subscribing a user's canvas to a window.